**Sometimes I have to end a self-hosted Managed Agents session container before it finishes. Can I just kill it?**

Avoid that if the session uses memory stores. A killed `EnvironmentWorker` (the SDK worker inside your container) runs no teardown, so memory edits it hasn't synced to Anthropic's store are never uploaded. Send a signal such as SIGTERM that your entrypoint turns into cancellation. A cancelled worker skips the final sync but still uploads the files that changed.

The conversion from signal to cancellation is code you write, as the worker has no signal handlers. In Python, cancel the task running `handle_item()`. In TypeScript, abort the `signal` passed to the worker. In Go, cancel the context. After sending SIGTERM, allow at least 30 s before any hard kill.